Dele, a freelance DevOps consultant, gets a message from a client: "The Claude bot on our repo is broken." The client runs it through their own cloud account and offers no further detail. Before reading every line of YAML, Dele wants to narrow the search.

A failing Claude Code GitHub Actions run that uses Amazon Bedrock, Google Cloud's Agent Platform, or Microsoft Foundry usually breaks in one of two places.

The first is authentication errors. These usually come from a misconfiguration of OpenID Connect (OIDC), the token mechanism the workflow uses to sign in to the cloud. Dele checks the `id-token: write` permission, the repository condition in the cloud's trust configuration, and the secret names.

The second is trigger and CI problems. These behave the same as when the action calls the Claude API, so the main Claude Code GitHub Actions troubleshooting guidance and the `anthropics/claude-code-action` FAQ cover them.